Memory Stores in Claude Managed Agents (beta) have a beta header of their own, `agent-memory-2026-07-22`. On memory store endpoints this header is a replacement for the general Managed Agents header `managed-agents-2026-04-01`, so a memory store request sends the memory header alone. Sending the two together returns a 400. Attaching a memory store to a session is a separate case: that is a session call, and it keeps using `managed-agents-2026-04-01`.